**UpHome Control plugin for Claude: which host does its connector talk to?**

It connects to `ai.up.homes`. That is the address given in the Claude marketplace listing for the connector, which appears there under the name Uphome Control. The connector is one of three components in the UpHome Control plugin, alongside the `control` skill and the `/project-health` command. The plugin lets you ask Claude about the buildings, apartments and controllers you manage in UpHome Admin. It is read-only and is for UpHome customers in the European Union.